**I'm new to MCP. How does a tool call become a task in the SEP-2322 example, and what do I get back?**

In the persistent workflow example of MCP proposal SEP-2322 (Multi Round-Trip Requests, created 2026-02-03), the client adds a `task` object to the `tools/call` params:

```json
{
  "jsonrpc": "2.0",
  "id": 1,
  "method": "tools/call",
  "params": { "name": "echo", "task": { "ttl": 60000 } }
}
```

The server's reply holds a task description under `result.task` instead of the tool output. It contains `taskId`, `status: "working"`, `statusMessage`, `createdAt`, `lastUpdatedAt`, `ttl` (60000 in the example) and `pollInterval` (100 in the example). The client uses that `taskId` in later calls. SEP-2322 is a historical record, and the current MCP specification takes precedence.